**Example 200 response of Retrieve a Memory Version (Amazon Bedrock)**

Retrieve a Memory Version, a beta Claude API endpoint on Amazon Bedrock, returns one entry from a memory's change history. Its example 200 response has thirteen top-level fields, with `type` set to `"memory_version"`, `operation` set to `"created"`, and `path` set to `"/preferences/formatting.md"`:

```json
{
  "id": "memver_011CZkZBJq5dWxk9fVLNcPht",
  "content": null,
  "content_sha256": "ba7936d94c84d948a2232088f78228f175df6a8353b2d5bc9228eee5794a0024",
  "content_size_bytes": 28,
  "created_at": "2026-03-15T10:00:00Z",
  "created_by": {
    "session_id": "sesn_011CZkZAtmR3yMPDzynEDxu7",
    "session_thread_id": "sthr_011CZkZVWa6oJjw1rgXZpnBt",
    "tool_use_id": "sevt_011CZkZHLu7fYzm1hXNPeRjv",
    "type": "session_actor"
  },
  "memory_id": "mem_011CZkZ9X2dpNyB6YbtxvB6e",
  "memory_store_id": "memstore_01Wf3kQ8tZxB2mVr7HcJ4aNd",
  "operation": "created",
  "path": "/preferences/formatting.md",
  "redacted_at": null,
  "redacted_by": null,
  "type": "memory_version"
}
```